**Telling whether a listed service account is archived**

Whether a service account has been archived can be read from a single value in the Anthropic Terraform provider's results: the account is archived when `archived_at` is set. Questions about timing are answered by two further String attributes, with the creation time in `created_at` and the time of the last update in `updated_at`. Each item returned by the `anthropic_service_accounts` data source exposes these as read-only attributes.